The guardrails of the Zoom plugin's macOS Join/Start Pattern open with the instruction "Keep SDK secret off client." The client here is the macOS app built on the Zoom Meeting SDK. Both flows in the pattern take their signature from the backend: the attendee join flow gets a short-lived signature, and the host start flow receives a role-aware one. The Zoom plugin sits under `partner-built/zoom-plugin` in Anthropic's knowledge-work-plugins GitHub repository.